Picture two colleagues working with the Claude API. One asks for code samples and implementations that she can replicate, and the right link for her is https://platform.claude.com/cookbook, the Claude Cookbook. The other asks for an application, built with the API, that he can deploy. He should be sent to the GitHub address https://github.com/anthropics/claude-quickstarts, where Anthropic keeps the Quickstarts.